**Q: Why does the Claude Security plugin's config audit single out cases where one setting overwrites another?**

A: That case is called a normalization write: one configuration option's value rewrites another option's value. The configuration interaction audit, stage 3 of the attack-surface-analysis skill in the Claude Security plugin for Claude Code, calls it a frequent source of connections between options. The reason it gives is that "every later read of the rewritten option sees the overridden value, with nothing marking the override." A normalization write is one of the five kinds of code link that connect two options on the audit's interaction map, and only connected combinations get analyzed.